**Q: New Claude Pro subscriber here. Where do I switch on the pay-as-you-go option for when I run out?**

The feature is called usage credits, and it's available on paid Claude plans (Pro, Max, and Ultra). To enable it:

1. Open Settings > Usage in your Claude account (claude.ai/settings/usage).
2. Find the **Usage credits** section and click the toggle to turn it on.
3. Set up a payment method if you haven't configured one yet.
4. Configure your spending preferences.

The toggle alone doesn't give you a balance. You then need to purchase credits with "Buy usage credits" to cover usage beyond your plan's limits, which is billed at standard API rates.